**Getting a real workbook out of Claude**

*Hi! I run a small team and would love Claude to hand me an actual Excel budget, not a table pasted in chat. What do I send from Python?*

Use Anthropic's pre-built `xlsx` Agent Skill. List it in the `container` parameter of a Messages API request and add the code execution tool, which Skills require, so pick a model that supports that tool:

```python
client = anthropic.Anthropic()

response = client.messages.create(
    model="claude-opus-5-6",
    max_tokens=4096,
    container={
        "skills": [{"type": "anthropic", "skill_id": "xlsx", "version": "latest"}]
    },
    messages=[
        {"role": "user", "content": "Create an Excel file with a simple budget spreadsheet"}
    ],
    tools=[{"type": "code_execution_20250825", "name": "code_execution"}],
)
```

Two steps remain. Collect each `file_id` from the response's code-execution tool result blocks, then fetch the workbook through the Files API with `client.files.download(file_id=file_id)`.